**`url`, `archive`, `npm` and `command` plugin sources**

`url`, `archive`, `npm` and `command` are source types that a plugin entry in a Claude Code `marketplace.json` can use besides a relative path, `github` and `git-subdir`. A `url` source is a git repository given by URL, on any host. An `archive` source is a zip file downloaded over HTTPS, and an `npm` source is an npm package. A `command` source is a directory produced by running a command on the machine where the plugin is installed.